A law librarian is skeptical of AI research tools. She wants to know where their answers draw from, and whether anything checks that a cited authority actually fits the point it is attached to.

Anthropic's case study on Law&Company, the company behind the Claude-powered legal assistant SuperLawyer, describes two steps. Law&Company secured an exclusive supply contract with Park Young Sa, described as South Korea's leading legal publishing house, and expected that expert legal content to improve response quality and reliability. It also implemented a citation appropriateness evaluation feature to mitigate hallucination, the tendency of AI models to produce false information. The case study presents the citation feature as a recent addition and part of Law&Company's focus on rapidly advancing its service to reduce hallucination.